**How to turn member feedback on or off in Claude Console**

Members of a Claude Console organization can submit feedback to Anthropic by giving a thumbs up or a thumbs down. An Admin of the Claude Console account controls whether members are able to do this. The control is a single switch, and changing it takes two steps.

**Before you start:** confirm that you are an Admin of the Claude Console account, since managing this setting is an Admin capability.

1. Open the Data retention page in Claude Console. Its address is platform.claude.com/settings/privacy. On that page, find the part labeled Usage data and feedback.
2. Toggle the feedback switch on or off.

The position of the switch determines what members of the organization can do:

- **On:** members are able to send thumbs up / thumbs down feedback to Anthropic.
- **Off:** members are not able to send thumbs up / thumbs down feedback to Anthropic.

Notice that the page name and the URL use different words. The page is titled Data retention, while its address ends in `/settings/privacy`. Both refer to the same place, so an Admin who was told to "go to Data retention" and an Admin who was given the link platform.claude.com/settings/privacy arrive at the same page, where Usage data and feedback holds the switch.